**Q: Our Claude Code policy sits in both a `managed-settings.json` file and a registry policy, and it's replacing our Claude Desktop policy. How do I get both to apply?**

Set `parentSettingsBehavior` to `"merge"` in the Claude Code managed settings. This fix applies when the device's managed settings come from a `managed-settings.json` file, a configuration profile, a registry policy, or server-managed settings. Add the key to each one that holds your Claude Code policy, which in your case means both the file and the registry policy. Claude Code reads the key only from the highest-priority source that the session uses, so setting it in a lower-priority one alone does nothing. The exception is a `policyHelper`: Claude Code never merges Claude Desktop's values with a helper's output.